Kwame leads a two-person team building a Zoom App for book clubs, and before they write any sync code he wants to know their options for keeping every participant's view identical during a meeting.

The Collaborate mode guide in the Zoom plugin for Claude, found in Anthropic's knowledge-work-plugins repository, describes three state synchronization patterns for Zoom Apps. The first is server relay with Socket.io, which the guide calls best for apps with a backend, with the server as the source of truth. The second is SDK message passing, which needs no server and sends direct peer messages through `connect()` and `postMessage()`. The third is CRDT with Y.js, which the guide calls best for collaborative editing such as text and whiteboards because it offers conflict-free resolution. Kwame's choice therefore turns on whether the team runs a backend and whether readers will edit shared content together.